**What is and is not included: artifacts under Claude Code Zero Data Retention**

Anthropic's Claude changelog describes how artifacts work for Claude Enterprise organizations that have Zero Data Retention (ZDR) for Claude Code, once the feature has been enabled. The table sets out where the lines fall.

| Question | Answer for these organizations |
|---|---|
| Do artifacts work in chat on desktop? | Yes |
| Do artifacts work in Claude Cowork on desktop? | Yes |
| Do artifacts work in Claude Code itself? | No |
| Which artifact types work? | Most of them |
| Does Claude Docs work? | No |
| Does ZDR cover artifacts? | No |

Two separate kinds of boundary appear here. One is about availability: an organization gets most artifact types in chat and Claude Cowork, while Claude Docs is excluded and Claude Code offers no artifacts. Before this change, these organizations could not use artifacts at all.

The other boundary is about data retention, and it holds even for the artifact types that do work. Having ZDR for Claude Code does not place artifacts under ZDR. The changelog states the point directly: "ZDR doesn't cover artifacts, so check that they fit your data policies first." Anthropic's guidance is therefore to compare artifacts against the organization's own data policies before enabling them.